**Where in the trace tree does `anthropic.model_request` hang?**

Under whichever step asked for the model to run. For this OpenTelemetry span from the Claude API, which covers one run of a model, there are four possible parents:

- the span of the API request itself, such as `anthropic.messages.create`;
- an `anthropic.session.turn` span, which covers one turn of a Managed Agents session;
- an `anthropic.compaction` span;
- a tool span, on the Messages API only, when the tool calls a model, as the advisor tool does.

A model request nested beneath a tool span therefore means that the tool made the call, while one directly beneath `anthropic.messages.create` was made by the request.